A developer who wants an assistant that listens, answers with Claude and speaks back with little delay can chain two services. ElevenLabs handles both audio ends, transcribing what the user said and voicing the answer, while Claude sits in the middle and generates the response text. Streaming Claude's output shortens the wait that the user perceives. A worked Python example of this pipeline, with timing measurements, appeared in the Claude Cookbook on November 24, 2025, under the title "Low latency voice assistant with ElevenLabs".